**After one background summary attempt came back with no block, I set `compaction_disabled = True` for the rest of the session. Overkill?**

Yes. With Claude's background compaction (beta), the rule against a second compaction request lasts only until the first one is swapped in or has failed. A response whose `stop_reason` isn't `"compaction"` counts as that failure: you keep the full history, nothing is pending any more, and a new compaction request is allowed. In Python, clearing the stored future is enough:

```python
if pending is not None and pending.done():
    swap_in(history, pending.result(), sent)
    pending = None
```

Here `pending` is the future for the compaction request, and `swap_in` edits `history` only when `stop_reason` is `"compaction"`. With `pending` reset, a size check that requires `pending is None` can start the next attempt.